Long context pricing means that a Claude model's prices change with the length of the prompt. It applies to some models, and Anthropic's Pricing page covers it. It also adds a step to rate derivation: after dividing amounts from `GET /v1/organizations/analytics/cost` by token counts from `GET /v1/organizations/analytics/usage` in the Usage and Cost Analytics API, the resulting rate for such a model has to be compared with the Pricing page before it is used.